Compacting the context of a tool runner is handled on the server when using the `anthropic` Python SDK 1.x. The client-side version, configured in 0.x through `tool_runner(compaction_control=...)`, is gone. Two arguments enable the server-side beta: `betas`, containing `"compact-2026-01-12"`, and `context_management`, whose `edits` list holds an entry of type `compact_20260112`. This example sets the trigger at 100,000 input tokens.

```python
runner = client.beta.messages.tool_runner(
    ...,
    betas=["compact-2026-01-12"],
    context_management={"edits": [{
        "type": "compact_20260112",
        "trigger": {"type": "input_tokens", "value": 100_000},
    }]},
)
```